**How new-style projects appear in session data**

*We just started using the new projects experience in Claude Enterprise. What do those conversations look like in the Compliance API, and why might a thread seem to appear twice?*

A project's conversation, and every thread in it, runs as one or more remote sessions, which `GET /v1/compliance/apps/sessions/remote` lists. You can recognize them by these fields:

```json
"agent_id": null,
"product_surface": "claude_projects",
"claude_project_id": "chan_01Hq7ZkXw3Tn5vB8mRc2LdPy"
```

`claude_project_id` holds the project's ID, which starts with `chan_` for these projects. The `user` object names the owner of the project, and `agent_id` stays `null`.

The apparent duplicate has an explanation. When a thread runs on a user's machine, the local session endpoints can return it as a local session too. No field connects that local record to the remote one.